**April 2024 tool use recipes in the Claude Cookbook**

Four Claude Cookbook recipes from April 2024 show tools given to Claude. "Using a calculator tool with Claude" handles arithmetic. "Using the Wolfram Alpha LLM API as a tool with Claude" handles computational queries. "Note-saving tool with Pydantic and Anthropic tool use" creates validated, type-safe tools from Pydantic models. "Creating a customer service agent with client-side tools" builds a chatbot with tools for customer lookup and order management.